**Code w/ Claude 2026 Tokyo: what formats were on the agenda, and did anything need booking?**

Office hours needed booking: attendees had to sign up in advance. Demos worked differently, and people could drop by for one between sessions. Both demos and office hours ran all day at Code w/ Claude 2026 Tokyo.

The scheduled talks were split between two stages, the Founder stage and the Builder stage, with morning and afternoon sessions. The agenda also listed a workshop from 14:00 to 14:45 Japan Standard Time, "Tool, skill, or subagent? Decomposing an agent that outgrew its prompt," with Karan Sampath of Anthropic.